**Q: We run several agents that talk to each other. If an attacker takes over one of them, the damage stops at whatever that one agent can access, doesn't it?**

Not necessarily. Anthropic's Zero Trust for AI agents guide warns about this situation under the name multi-agent coordination, which is agents communicating with other agents. That communication creates trust relationships between the agents. According to the guide, those relationships let attackers compromise one agent and pivot through others, potentially reaching systems that the initial target couldn't access directly. The first agent's own access is therefore not a reliable limit on how far an attacker can get.